Before an admin can attach the organization's own encryption key to a Claude Console workspace, the organization itself has to be granted access to the feature. It can apply for Enterprise Data Controls, or ask its Anthropic account team if it wants access without Enterprise Frontier Safeguards (EFS). It can also get access as part of setting up EFS, a beta offering. Each of these paths leads to the customer-managed key (CMEK) feature.